Aisha built a refund assistant for an online shop. After a refund goes through, she takes away its ability to issue another one. Her code later changes the message history, and she worries that the refund ability might quietly start working again. She also needs to restore it deliberately when a supervisor approves a second refund.

Her assistant uses `BetaToolRunner`, the Anthropic TypeScript SDK's tool runner, with `betas: ['inline-tools-2026-09-15']`. A tool taken away with `removeTools()` stays removed whatever happens to the message history later, so editing messages doesn't bring it back. To restore it, she passes the tool to `addTools()` again:

```ts
for await (const message of runner) {
  if (refundJustIssued()) {
    runner.removeTools(refundTool);
  }
  if (supervisorApproved()) {
    runner.addTools(refundTool);
  }
}
```

The two condition functions and `refundTool` are Aisha's own code.